Benedict, a finance analyst, had Claude build an interactive budget dashboard in Claude Desktop while the company ran the app through its cloud provider. After signing in to Claude Enterprise, he opens the **Artifacts** page, and the dashboard isn't there.

Interactive pages like his are called live artifacts, and the migration from a cloud provider to Claude Enterprise doesn't include them. The **Artifacts** page in Claude Enterprise doesn't list them, so waiting for the migration to finish won't make the dashboard appear.

The dashboard hasn't been deleted. A live artifact's files stay on the computer, by default in `~/Claude/`, and that folder is where Benedict should look first. His chats, which appear as tasks, and his projects migrate automatically, apart from certain excluded folders.